**How to fill in a row of the bad actor ranking**

The bad actor ranking is the batch mode of the breakdown-diagnosis skill in Anthropic's Claude for Manufacturing plugin. It lists a plant's assets by how much downtime they cause. The skill specifies seven columns for each row.

1. Name the asset in the plant's own vocabulary, as given in the `## Plant context` block.
2. Enter total downtime minutes over a stated time window.
3. Enter the failure count over that same window.
4. Enter MTTR, the mean time from down to running again.
5. Give the most common reason code and the share of events that it accounts for.
6. Add a recurring theme from the close-out notes, where the notes support one.
7. Record history coverage.

Step 6 is what the skill calls the differentiated column, the one that makes the output more than a pivot table. Minutes and event counts such as "spindle motor, 412 minutes, 6 events" amount to a spreadsheet. An observation such as "four of six close-out notes mention coupling alignment" turns the same row into a recommendation.

Steps 2, 3 and 7 depend on the window. The skill tells Claude to state the window and to check that every asset has data across the whole of it. An asset commissioned two months into a twelve-month window will look better than it is. In that case Claude is to report the asset's actual coverage rather than its apparent total.